**Q: I skimmed the Zoom plugin's Linux session-join bot and assumed it keeps a plain global `bool` to know when to quit. Is that how it works?**

No. The flag belongs to the `BotDelegate` class, and it is atomic. In the Zoom plugin's Linux Video SDK session-join example (anthropics/knowledge-work-plugins), `BotDelegate` is the bot's callback class, and it holds a private `std::atomic<bool> running_`:

```cpp
public:
    BotDelegate() : running_(true) {}

    bool isRunning() const { return running_; }
    void stop() { running_ = false; }

private:
    std::atomic<bool> running_;
```

The constructor sets `running_` to true. Outside code reads the flag through `isRunning()` and clears it through `stop()`, which sets it to false. The example's `onSessionLeave()` handler in BotDelegate.cpp also sets `running_` to false when the session is left.